"Migration from JWT (Deprecated)" is the part of the partner-built Zoom plugin's authentication guide (anthropics/knowledge-work-plugins) that sets out how to move a deprecated Zoom JWT app to Server-to-Server OAuth. It gives five steps in order:

1. Create new Server-to-Server OAuth app
2. Request same scopes
3. Update code to use OAuth token endpoint
4. Test thoroughly
5. Delete JWT app

Scopes are the permissions an app requests, such as `meeting:read` or `user:read`.